**How later tool turns build on earlier ones**

A complex request may take several tools and several turns to answer fully, with each turn drawing on results from the ones before. An application using the Claude API makes this possible by looping and keeping the full context, both Claude's replies and the output of the tools the application ran. The thing that preserves this context from turn to turn is the conversation history.